Channel splits, product splits, and settlement timing can come from any system ranked below the one chosen for revenue, but totals cannot. The ranking runs ledger, then processor, then storefront, and where two ledgers are connected, the owner's named source of record takes the ledger's place at the top. A business with both Xero and Shopify would therefore get its revenue total from Xero and its product mix from Shopify. Anthropic's Small Business plugin sets out this order in its business-pulse skill.